**Which base error class do the Python and TypeScript SDKs share?**

A developer who wants a general fallback for Claude API failures needs a base exception class, and the choices differ by language. TypeScript offers one, `Anthropic.APIError`. Python offers that same name as `anthropic.APIError` and adds a second, `anthropic.APIStatusError`. The shared base across the two Anthropic SDKs is therefore `APIError`. A TypeScript check against `APIStatusError` refers to a class that the TypeScript SDK does not provide.